# Timeline of a breakout session in Zoom Meeting SDK calls

This timeline follows breakout rooms, the small groups split from a Zoom meeting, from before they open until they close. The method names are those shown in the Zoom plugin's breakout rooms reference in anthropics/knowledge-work-plugins. On mobile the actions belong to the admin helper, typed `MobileRTCBOAdmin` on iOS.

**Before opening.** Listeners are put in place. An iOS app implements `MobileRTCMeetingServiceDelegate`, whose method `onMeetingBreakoutRoomStatusChanged:(MobileRTCBreakoutRoomStatus)status` has the value `MobileRTCBreakoutRoomStatusNotStarted` for this stage. A Windows C++ app includes `meeting_breakout_rooms_interface.h`, obtains an `IMeetingBreakoutRoomsController` with `pMeetingService->GetBreakoutRoomsController(nullptr)`, and registers its `IMeetingBreakoutRoomsEvent` subclass through `SetEvent()`.

**Opening.** Android calls `openAllRooms()`, and iOS calls `openAllRoomsCompletion:`.

```objc
[boAdmin openAllRoomsCompletion:^(NSError *error) {
    if (!error) {
        NSLog(@"Rooms opened");
    }
}];
```

The matching iOS status is `MobileRTCBreakoutRoomStatusStarted`. On Windows, the override of `OnBreakoutRoomsStartedNotification(const wchar_t* stBID)` handles the start.

**Placing people.** An iOS app sends a user to a room with `assignUser:toRoom:completion:`, and an Android app uses `assignUser(userId, roomId)`. If someone needs to change rooms on Android, a further `assignUser(userId, newRoomId)` removes them from the earlier room.

**Warning the groups.** The Android admin helper can send a message with `broadcastToAll`.

```kotlin
admin?.broadcastToAll("Please return in 2 minutes")
```

**Closing.** Android ends the rooms with `closeAllRooms()` and iOS with `closeAllRoomsCompletion:`. The iOS delegate's value for this last stage is `MobileRTCBreakoutRoomStatusClosed`.